**A plugin that sat on a Claude Tag Bundle for months won't go back on**

An administrator may have set the plugin to `not_available`, or a group may have gained its own setting, while it was on the Bundle. Once removed, it must pass all the conditions for adding again, and a restriction on changes rules out the attempt. Clearing the blocking settings can widen which members get the plugin, so record them first and reapply them once every Bundle has it again. That is how the beta Claude Tag API (Claude Enterprise only) treats removed plugins.